**My agent config has `{ "type": "custom", "skill_id": "skill_abc123", "version": "1" }`. Can I fetch precisely that version, not the skill in general?**

Yes. The Claude Skills API gives every version its own address, `/v1/skills/{skill_id}/versions/{version}`. For the entry in your Managed Agents config, GetVersion looks like this:

```http
GET /v1/skills/skill_abc123/versions/1
anthropic-version: 2026-10-21
x-api-key: <key>
```

The same path accepts `DELETE`, which is DeleteVersion and deletes that version. Check the path before sending a delete: `DELETE /v1/skills/{skill_id}`, without the `/versions/{version}` part, is DeleteSkill and targets the skill itself. Managed Agents endpoints require a beta header, but these Skills API calls are out of beta and need none.